**An HTTP wrapper that adds parameters breaks the call**

*Our shared HTTP client tacks a tracing parameter onto every URL and only sets the key header. APIs usually ignore extras like that, so why does the Compliance API reject my Security posture request?*

This endpoint doesn't ignore them, and your client breaks two rules. `GET /v1/compliance/organizations/{organization_id}/security_posture` accepts no query parameters, so a request with any query parameter returns 400. It also requires the `anthropic-version` header, and a request without it returns 400 as well.

Fixing only one problem leaves you with the same status code. Stop the client from appending anything after `/security_posture`, and send the version header next to your Compliance Access Key:

```bash
-H "x-api-key: $ANTHROPIC_COMPLIANCE_ACCESS_KEY" \
-H "anthropic-version: 2026-10-21"
```